"Tunnel stack" is the name for the pair of containers that a developer runs in the MCP tunnels quickstart on Claude Platform (research preview). One container is the proxy, defined as the `mcp-proxy` service, and the other is `cloudflared`. A sample MCP server runs alongside the stack and is not counted as one of its two containers. With everything up, Claude reaches the sample server at `https://echo.<your-tunnel-domain>/mcp`, while no public port is listening.